A role with `AnthropicInferenceAccess` can still download a stored file or a finished batch's results from a Claude Platform on AWS workspace where uploads and new batches are denied. The managed policy's `Get*` wildcard includes `GetFile` and `GetBatchInference`, which cover content and results as well as metadata. A Deny listing just `aws-external-anthropic:CreateBatchInference` and `aws-external-anthropic:CreateFile` reaches creation and nothing further. Get, list, cancel and delete operations are denied only when the Deny names them too.